**SNOMED CT Terminology: who builds it**

The SNOMED CT Terminology connector for Claude is built and maintained by SNOMED International. That organization owns SNOMED CT, the clinical terminology that the connector makes available to Claude. It is also SNOMED International's terminology server that the connector uses, so the terminology, the server and the connector all trace back to the same body.